**Q: I know I'm supposed to pin down one thing about my project and leave the rest open, but how do I pick which one? Does Anthropic's bio-research plugin give any guidance?**

It does. The Parameter Fixation Strategy reference, part of the scientific-problem-selection skill in the bio-research plugin (in Anthropic's knowledge-work-plugins repository), devotes Phase 5 to this choice. A parameter is one of the choices that define a project, such as the system, question, tool or application. Phase 5 poses four strategic questions:

1. What can you prototype quickly?
2. What are people around you unusually good at?
3. What do you enjoy so much you don't think of it as work?
4. What's your competitive advantage?

The answers are meant to identify the parameter to hold fixed while the others float.